To keep a prototype simple, a procurement engineer left caching out of a supplier-vetting agent altogether. Each vetting request has Claude search the web for a manufacturer, fetch several pages and run some code, and the engineer would like the later steps to stop reprocessing what the earlier steps gathered.

Prompt caching in the Claude API covers this case. When Claude uses a server tool such as web search, web fetch or code execution, the API puts an automatic cache breakpoint on the result before the next iteration of the agentic loop. Later iterations of that same request can then read the growing prefix from cache instead of processing it again.

The prototype misses out because a request with no `cache_control` marker gets no automatic breakpoint. Adding one, such as `"cache_control": {"type": "ephemeral"}` on the last entry in `tools`, meets the condition. The automatic breakpoint uses the default 5-minute TTL.